Six charts describe a company's market and competitors in the equity research initiation report that Anthropic's template outlines. Market size is shown as an area chart with its compound annual growth rate (CAGR), and competitors are placed on a 2×2 landscape map. Market share appears twice, as a pie chart and as a line chart over time. A segmentation of the total addressable market (TAM) and industry trend charts complete the set. The initiating-coverage skill's `report-template.md`, in the anthropics/financial-services repository, places them in Industry Overview on pages 25-30.